**A recipe note that will not download**

A bakery franchise backs up the text notes that staff add to their Claude projects. One note fails on both the call for its content and the call for its details.

Both calls to the Claude Compliance API return a 404 with type `not_found_error`:

```text
No project document found with the provided id.
```

The document content and metadata endpoints send this message when the project document ID does not exist or the document has been deleted. It concerns text project documents, whose IDs start with `claude_proj_doc_`. It does not apply to project files, whose `claude_proj_file_...` IDs have a different 404, `No file is found with the provided id.`

The developer should confirm that the stored ID has the `claude_proj_doc_` prefix, then list the project's current attachments with `GET /v1/compliance/apps/projects/{project_id}/attachments`. A document missing from that list was deleted.